**The Trusted devices section of Claude account settings**

The **Trusted devices** section at claude.ai/settings/account lists the devices a member has enrolled for Trusted Devices, the setting that requires a verified device for viewing or steering Claude Code Remote Control sessions. Each entry shows the device's name, platform, and enrollment date. Members review and revoke their own devices there. Removing a device revokes its credential immediately, and the same device can re-enroll later. A browser that enrolled in the background through a device-bound sign-in might not be listed.